**Does Claude Code have any built-in guidance on tracing for Claude API work, or do I need to piece it together myself?**

It has some. Claude Code 2.1.301 (October 15, 2026) added OpenTelemetry tracing guidance to the `claude-api` skill, which you invoke as `/claude-api`. The added material includes setting up trace destinations with the `ant` CLI.

If you want help from Claude Code with OpenTelemetry tracing or with configuring where traces are sent, the `claude-api` skill is the one to use. The guidance arrived in 2.1.301, so check `claude --version` first if the skill doesn't seem to cover the topic.